**Troubleshooting: replacing the standard package with the offline package on Windows**

These entries apply to Claude Desktop on third-party (3P) when the installed standard package and the offline package have the same version.

**The device runs Windows 10, or a profile won't open.**
Don't remove the package if the Windows build is below 22000. The same holds if you can't look in a user's profile, for example because access is denied or the profile container isn't attached. Contact your Anthropic representative.

**A package is still listed after the removal.**
If `Get-AppxPackage -AllUsers -Name Claude` returns a package after you removed the standard one, stop there. Don't provision the offline package and don't have users sign out. Contact your Anthropic representative.

**Provisioning reports that access is denied.**
Provisioning runs right after the removal, in one of two ways. The system account runs Anthropic's Intune script `Install-Claude.ps1 -MsixPath <path to offline .msix>`, or an elevated session runs:

```powershell
Add-AppxProvisionedPackage -Online -PackagePath <path to offline .msix> -SkipLicense
```

The command can fail with error `0x80070005` ("Access is denied"). The script can print "ERROR: Access is denied." and exit with code 1. In both cases, have each signed-in user select **☰ > File > Exit**, then run it again right away.

**The retry fails, or the error is different.**
Don't restart the device or have users sign out. Contact your Anthropic representative.

**Provisioning succeeded, but a user doesn't have the app.**
Users get Claude Desktop after they next sign in to Windows.

**The app fails the final check.**
Ask a user without administrator rights who has used Claude Desktop to sign in, start a conversation and a task, and look for earlier conversations. If either doesn't start or earlier conversations aren't listed, contact your Anthropic representative.